**Q: Code review question. Our dispatcher for Claude's computer use toolset (`computer_toolset_20260801`) hardcodes today's member names and crashes on anything else. How should it be hardened?**

Make two changes. First, key the routing on the pair (`toolset_name`, `name`). The field `"toolset_name": "computer"` is what marks a `tool_use` block as a computer action, and `name` alone is ambiguous: a custom tool declared in the same request can have the same name as a member tool, and a later toolset version can introduce new members.

Second, replace the crash with an answer. When Claude calls a member that you haven't implemented, or one that you withheld through `configs`, reply to that block with a `tool_result` in which `is_error` is `true`.